**Sampling logs on a platform with Enterprise Frontier Safeguards**

*Asked by an SRE:* To cut log volume we keep 1 in 100 Claude API responses. We're about to offer Enterprise Frontier Safeguards (EFS). Anything we shouldn't sample?

*Answer:* Exempt one small pair of values from sampling: the response's `msg_...` message ID and the user profile ID that you sent in the `anthropic-user-profile-id` header. A platform offering EFS logs that pair for each response that has such a message ID.

The log can help you trace Safety Cases and Access Transparency records to a particular customer. With a 1% sample, the message ID that you later want to look up would usually be missing, and so would its link to the customer's user profile.